Before any LSEG data is pulled for an equity research snapshot, Claude is instructed to collect input from the user. The one item marked as required is a ticker symbol in IBES ticker format, such as AAPL, MSFT or VOD. If the user names no forward period, the next 2 fiscal years are used. Claude also asks about particular focus areas, with earnings, revenue and dividends given as examples. These instructions form the first step of `/research-equity` in the partner-built LSEG Financial Analytics Plugin.